`d/dumb` is the terminal description read by the `bash` of a self-hosted Claude Managed Agents worker, and `TERMINFO` has to name its parent directory. On a base other than Alpine, such as Debian or Ubuntu, that directory is `/lib/terminfo` or `/usr/share/terminfo`, depending on which one holds the file. Use one path in both Dockerfile lines. For an image where the file is under `/lib/terminfo`:

```dockerfile
ENV INPUTRC=/etc/inputrc TERMINFO=/lib/terminfo HISTFILE=/dev/null
RUN test -r /lib/terminfo/d/dumb
```